Only the Claude Code session that ran a Claude Security scan can continue it, and a closed session can be reopened with:

```
claude --resume
```

Claude gives the user both points, says it cannot see the scan, and stops whenever the conversation does not show the complete `args` and Run ID of the scan's last `Workflow` call. Those values may appear at the call itself or in the notice announcing that it stopped. The requirement is the first step of `continue-scan.md`, the Claude Security plugin's recipe for resuming a stopped scan.